In a physics homework helper, a "How Claude reasoned" drawer used to hold a summary of the thinking. The developer recently switched the streamed Messages API request to get brief status lines during the wait, and now the drawer contains only those brief lines.

The switch enabled thinking titles, the beta feature turned on with `"display": "titles"` in the `thinking` field and the `thinking-display-titles-2026-12-01` beta. Titles take the place of the summary in each thinking block. A single request therefore gets titles or summaries, never both.

The developer has to choose one per request. Keeping `"titles"` gives students a status line about what Claude is working on, and the drawer no longer has a summary to show. If showing the reasoning matters more for learning, the request should ask for a summary of the thinking, without titles.